A program engineer gathering inputs for a design comparison finds that they don't match: one criterion was rated 1–5 by a colleague, another is a raw number from a simulation, and a third was scored 1–10 by a different reviewer on a prior study. Weighting them as they stand would mix incompatible scales. The trade-study-report skill in the Claude for Manufacturing plugin tells Claude to normalize the scores onto one comparable scale before weighting, and to show the work by placing the raw value, the scale it came from and the normalized value side by side. The skill's reason concerns whoever checks the math. A reviewer needs to see both the original and the converted figure; without them, the weighted total is unverifiable even when it is correct.